A team that makes a grant-writing assistant is moving it from direct Messages API calls to Managed Agents. Their funder guidelines and budget sheets are already stored with Anthropic, each under its own ID, and the developer wants the agent to work with those same materials during a session.

Those stored files come from the Claude Files API, and the way they are used differs by product. Managed Agents offers two routes. The first is to mount the files in the session's sandbox. The second is to refer to a file's `file_id`, the unique identifier returned at upload, in a `user.message` event.

The team's older Messages API code placed the `file_id` in a `document`, `image`, or `container_upload` block of a request. For the Managed Agents version, they can mount the budget sheets in the sandbox and refer to a guidelines file from a `user.message` event.